**Q: I've worked in compensation for years, and a number without reasoning isn't much use to me. Does the Ravio MCP have anything that explains its figures?**

It has four explanation tools. The Ravio MCP, the connector that links Claude to Ravio's compensation benchmarks and to your own pay and salary bands, includes `explain_band_market_target`, `explain_benchmark_differential`, `explain_category_gender_pay_gap` and `explain_employee_target`. Their names show what each one covers: a band's market target, a benchmark differential, a category's gender pay gap, and an employee's target. Ravio's listing in the Claude marketplace also claims a transparent methodology behind every insight. The connector requires an Admin, HR, Market Analyst, or Recruiter role on a paid Ravio plan.